**Memo to a new teammate: four habits for working with outcomes**

Welcome. Our agents run on Claude Managed Agents (beta), and jobs with a single deliverable use outcomes: we state what "done" means in a rubric, and a separate grader checks each iteration until the work passes, runs out of iterations or is interrupted. These four habits will save you time.

First, look for the outcome among the events. Newcomers often try to pass `outcome`, `rubric` or `description` as arguments to `sessions.create()`. None of them belongs there. An outcome always travels as a `user.define_outcome` event, either sent after the session exists or placed in the `initial_events` array at creation.

Second, resist the urge to encourage the agent. It already knows to work until a terminal result, so don't send "keep going" prompts. If you have real direction to give, such as "group the table by region," you may send a `user.message` mid-outcome. It returns a 400 when the session is paused at its budget (`budget_reached`). It also returns a 400 when the session is waiting on us (`requires_action`), although sessions with async tools usually accept it there.

Third, know where the work lands. The agent writes deliverables to `/mnt/session/outputs/`. That holds everywhere except self-hosted sandboxes, where the directory does not exist, so check which kind of sandbox a job uses before you rely on the path.

Fourth, don't throw a session away when the grader is done. After a terminal result (`satisfied`, `max_iterations_reached`, `failed` or `interrupted`), you can ask the same session a follow-up question or give it another `user.define_outcome`. Its history carries across chained outcomes, so the second task can build on what happened in the first.